# Timeline: From Unassigned User to Help Request in a Zoom Breakout Session

This sequence traces one participant through a breakout session built on the Zoom Windows Meeting SDK, using calls from the breakout rooms example in the Zoom plugin for Claude.

**Before assignment.** The host's app calls `GetUnassignedUserList()` on `IBOData`, the interface of the Data role that reads breakout room information. The result holds the IDs of users who have no room yet. `GetBOUserName(userId)` supplies each name, and `IsBOUserMyself(userId)` lets the example append " (me)" to the current user's entry. The example's test for an empty result covers two cases:

```cpp
if (!unassigned || unassigned->GetCount() == 0) {
    std::cout << "[BO] No unassigned users" << std::endl;
    return;
}
```

**At the start.** Rooms need people in them. Error code 6, `BOControllerError_NO_ONE_HAS_BEEN_ASSIGNED`, means that the rooms cannot start since no users are assigned. Code 100, `BOControllerError_UNKNOWN`, marks an unknown error.

**On joining.** The participant holds the Attendee role, `IBOAttendee`. `GetBoName()` tells the app which room was assigned, and `JoinBo()` enters it. No room ID is passed, and the returned bool shows whether the call succeeded.

**During the session.** When the participant wants the host, the example first asks `IsHostInThisBO()`. Only a false answer, meaning the host is not already there, leads to `RequestForHelp()`, whose bool result the example prints as "sent" or "FAILED".

**On the host's side.** The Admin role's listener receives `onHelpRequestReceived(const zchar_t* strUserID)` and can respond with `JoinBOByUserRequest(strUserID)` or `IgnoreUserHelpRequest(strUserID)`.